At a school district's IT help desk, an agent built on Claude Fable 5.2 checks with a technician before tagging a ticket, before looking up a laptop's serial number, and before drafting a reply. The developer is about to write "use your own judgment more" in the system prompt.

An instruction like that is too vague for Claude Fable 5.2. What fits is naming the steps that need no approval, one by one, so the model knows which routine work it can do alone. For this desk, the developer might write:

```text
You can tag tickets, look up device records, and draft replies without asking for approval.
```

The line goes into new conversations only, because changing `system` on a resumed conversation can cause a 400 error. For risky or irreversible actions, such as wiping a device, the developer keeps a separate confirmation step.